# Worked example: a to-do field in a Claude Code mod

A Claude Code mod is a plugin whose JavaScript hooks can draw interface, such as a pane. The `ui.render` hook below draws one `Input`, the element that takes typed text, in a pane opened with the id `todo`.

```javascript
let tasks = []

on('ui.render', { component: 'Pane' }, async ($, e, next) => {
  if (e.requestId !== 'todo') return next(e)
  const { Box, Text, Input } = $.ui.resolve(e)
  return Box({
    flexDirection: 'column',
    children: [
      Input({
        key: 'new-task',
        label: 'Task',
        placeholder: 'What needs doing?',
        value: '',
        submitLabel: 'save',
        onSubmit: async (value) => {
          if (!value.trim()) return
          tasks = [...tasks, value.trim()]
          $.ui.invalidate('ui.render')
          await $.store.set('tasks', tasks)
        },
      }),
      ...tasks.map((task) => Text({ children: [task] })),
    ],
  })
})
```

In the terminal, the field's line reads `Task: What needs doing? ⏎ save`. The `label` comes first, and the terminal adds `: ` after it. Because `value`, the starting text, is empty, the dim `placeholder` is visible. The `submitLabel` follows `⏎` and tells the user what Enter will do.

The `onSubmit` callback takes three steps in order: it updates `tasks`, requests a redraw, and saves the list. Pressing Enter here only adds a row. Claude Code starts no turn from a submitted `Input` unless the callback calls `$.prompt.submit`.

The save goes to `$.store`, a key-value store that Claude Code keeps as a JSON file belonging to the plugin under `~/.claude/plugins/store/`. An array of strings qualifies, since `$.store.set(key, value)` accepts any JSON value.

Saving alone doesn't bring the tasks back in the next local session. Load them when the session begins, with a default because `$.store.get` resolves to `undefined` for a missing key:

```javascript
on('session.start', async ($, e, next) => {
  tasks = (await $.store.get('tasks')) ?? []
  return next(e)
})
```